`data.call_logs` is the legacy response shape that Zoom's CRM-Sample app still used to map responses when the Zoom plugin for Claude reviewed it. The review, in the phone skill's `crm-sample-validation.md`, listed this among the contradictions and drift issues it found, because migration docs push toward the call history/call element shapes instead. The plugin is partner-built and is part of the anthropics/knowledge-work-plugins repository on GitHub.